**The 30-second rule for old refresh tokens**

Losing every token of a customer billing connection at once, even the live access token, can result from resending an outdated credential. Consider an app that refreshes, fails to save the new value, and later refreshes again with the old one. If more than 30 seconds have passed since the refresh that replaced it, the resend triggers revocation. In the Claude Platform OAuth beta, this rule governs the `refresh_token` of a `billing:attribution` connection.